An outbound rep selling warehouse equipment has found a prospect whose employer is also unknown to her team. She wants the firm's size, industry and location before writing to him, without results from similarly named businesses.

The Common Room plugin's contact-research skill covers this. When a person turns up in Prospector, the data used for people outside the workspace, and their company isn't in Common Room, the skill has Claude look up `ProspectorCompany` with `groupWebsite` `eq` the company's domain. It requests `description`, `employees`, `revenueRange`, `subIndustry`, `technologies` and `location`. The comparison must be an exact match with `eq`, because `like` returns unrelated companies. Those fields feed the skill's "Not in Common Room" output, which shows only the fields that were returned.